# Code review: vault and memory store events from Claude API beta webhooks

The submitted Python code takes an event data object from the Claude API's beta webhooks, as a dictionary, and returns the resource it refers to.

```python
def resource_key(event_data: dict) -> str:
    if event_data["type"].startswith("vault"):
        return event_data["vault_id"]
    if event_data["type"] == "memory_store.updated":
        return event_data["id"]
```

**Comment 1: the prefix `vault` matches two families.** Vault events are `vault.created`, `vault.archived` and `vault.deleted` (`BetaWebhookVaultCreatedEventData`, `BetaWebhookVaultArchivedEventData`, `BetaWebhookVaultDeletedEventData`). In these, `vault_id` is the vault that triggered the event. Vault credential events also start with `vault`: `vault_credential.created`, `vault_credential.archived`, `vault_credential.deleted` and `vault_credential.refresh_failed` (`BetaWebhookVaultCredentialCreatedEventData`, `BetaWebhookVaultCredentialArchivedEventData`, `BetaWebhookVaultCredentialDeletedEventData`, `BetaWebhookVaultCredentialRefreshFailedEventData`). There, `vault_id` is the vault that owns the credential, and the credential is in `vault_credential_id`. The code raises no error but returns the owner instead of the credential.

**Comment 2: `memory_store.updated` is not a defined type.** Memory stores have three event types: `memory_store.created`, `memory_store.archived` and `memory_store.deleted` (`BetaWebhookMemoryStoreCreatedEventData`, `BetaWebhookMemoryStoreArchivedEventData`, `BetaWebhookMemoryStoreDeletedEventData`).

**Comment 3: `id` is deprecated.** Use the field named for the resource, here `memory_store_id`.

Suggested revision:

```python
KEY_FIELD = {
    "vault": "vault_id",
    "vault_credential": "vault_credential_id",
    "memory_store": "memory_store_id",
}

def resource_key(event_data: dict) -> str:
    prefix = event_data["type"].split(".")[0]
    return event_data[KEY_FIELD[prefix]]
```

All ten of these types also carry `organization_id`, `workspace_id` and `id`, so recording the workspace next to the key is safe for these three families.